**Where a streaming client finds the token for resuming a Claude turn**

A client that streams with the Claude API's Resumable Messages beta receives the token near the end of the paused stream. The block closes first, for example with `{"type": "content_block_stop", "index": 1, "incomplete": true}`, and `message_stop` comes last. Between the two arrives an event whose `delta` looks like this for a pause at `max_tokens`:

```json
{"stop_reason": "max_tokens", "stop_sequence": null, "stop_details": {"type": "max_tokens", "resumption": {"type": "available", "token": "Er0BCkYIBxgC..."}}}
```

That middle event is `message_delta`.